On May 7, 2026, from 10:00AM to 10:45AM, Anthropic's developer conference in San Francisco had a workshop on its schedule led by Thariq Shihipar, who works at Anthropic. The conference was Code w/ Claude 2026 San Francisco, whose keynotes, demos and conversations with the teams behind Claude were recorded for replay. Shihipar's session, listed with the session type Workshop, carried the name "How we Claude Code".